A manufacturing plant's accountant usually finishes matching accounts whenever other work allows, sometimes weeks into the next month, and her manager asks what a reasonable deadline would be. On timeliness, the reconciliation skill in Anthropic's finance plugin says reconciliations should be completed within the close calendar deadline. It describes that deadline as typically T+3 to T+5 business days after period end, meaning three to five business days once the period has closed. The word "typically" matters: the binding date is the one on the organization's own close calendar, and the range is the usual case. Her manager can set the plant's target against that calendar. The skill assists with reconciliation workflows without providing financial advice, and qualified financial professionals should review each reconciliation before sign-off.